**I assume Airtree turned to Claude Cowork because its investors couldn't get the data they needed. Was that the problem?**

No. Jackie Vullinghs, a Partner at the venture capital firm Airtree, told Anthropic that the biggest operational pain point before Claude Cowork wasn't access to information. The firm had everything it needed for board reports, portfolio updates, market research, and marketing materials. The trouble was that it was scattered across Google Workspace, Slack, Notion, Affinity, Sigma, Webflow, Typeform, and Canva. Pulling data and synthesizing insights across those platforms was "slow, fragmented, and inefficient," in Vullinghs's words. Airtree had tried ad-hoc dashboards, new Slack channels, and consolidated reporting to share context and avoid duplication, but those efforts hadn't fully connected the team with its information.